An estimator building a quote finds four different numbers attached to the same part in NetSuite and cannot tell which one the software will use. NetSuite accounts are customised, so one idea can live in several fields. For that reason Claude for Manufacturing onboarding records which field holds each kind of cost and the order in which skills read them. The usual NetSuite fields are:

| Read order | Meaning | Usual field |
|---|---|---|
| 1 | Standard cost | `standardcost` (only with Standard Costing on) |
| 2 | Average cost | `averagecost` |
| 3 | Last purchase price | `lastpurchaseprice` |
| 4 | Purchase price | `cost` |

These are the usual homes; the plant's own mapping is what onboarding writes into its ERP scope.